**My pipeline's write to the Claude Desktop config got a 409. Can I just resend the same body?**

Resending won't help. On the Admin API's `desktop_config` endpoint, `409` means the `expected_version` you sent is not the current version, as happens when someone changes the Enterprise Admin Console configuration after your read. Read the configuration again, save it as `desktop-config.json`, rebuild the write body, and reapply your change:

```bash
jq -e 'select(.version != null) | {config, status, group_settings, expected_version: .version}' \
  desktop-config.json > update.json
```

That command copies the fresh `version` into `expected_version`. Edit `update.json` and POST it. Dropping `expected_version` removes the check, but then the last writer wins, and a write replaces the whole document.